# Interview guide: screening questions on building agents with Claude's Messages API

Use these prompts with candidates who will write custom agent loops on the Messages API, Anthropic's interface for prompting Claude directly. Each one lists what a strong answer contains.

**1. "Your agent needs live shipping rates from a carrier's API. How does Claude get them?"**
Listen for tool use. The developer gives Claude tools, and those tools are its route to external services and APIs from within the Messages API.

**2. "One supplier offers only a web portal, and another only a desktop program. What do you reach for?"**
A good candidate names two different tools. The browser use tool lets Claude navigate, read and interact with webpages. The computer use tool controls a desktop computer environment. Give extra credit for noting that the browser is one the developer runs.

**3. "How would you set a token budget for a whole multi-step job?"**
The answer is a task budget, set with `output_config.task_budget`. Two details matter. Its scope is the full agentic loop, and it is advisory. Probe further if the candidate describes it as an enforced ceiling.

**4. "Which models can you call through this API, and what is its data handling status?"**
All Claude models support the Messages API. It is eligible for zero data retention and for HIPAA readiness. The complete answer adds the exception: for zero data retention, restrictions apply to Covered Models.

Score one point for each correct feature name and one for each qualifier (developer-run browser, advisory budget, Covered Models restrictions).